Putting a customer's visit into a GoHighLevel calendar is one job covered by Appointment Booking for GoHighLevel, a MakeBox plugin in the Claude marketplace. The customer can be someone already known or someone new, and in both cases approval comes before the booking. When a user asks Claude to schedule someone or add a visit, the matching skill is `book-appointment`.